Anthropic's article "Eight trends defining how software gets built in 2026," published on January 21, 2026, named four areas that it said demand immediate attention from organizations planning their 2026 priorities. The first two were mastering multi-agent coordination and scaling human-agent oversight through AI-automated review. The other two were extending agentic coding (developing software with AI agents that write code) beyond engineering teams and embedding security architecture from the earliest stages.